**Questions developers ask before a long Managed Agents conversation**

*Will the session stop when the conversation outgrows the context window?*
Sessions in Claude Managed Agents include context compaction. As a session nears the maximum context, the API condenses the session history automatically so that the interaction can continue.

*Each turn repeats the earlier history. Do I need to build caching for that?*
Prompt caching is another built-in session feature. Historical tokens that repeat are cached, and this lowers both processing time and cost. The price of a cache read differs by model, so there is no single figure to plan around.

*How do I switch on extended thinking?*
It is already on, because extended thinking is the default in Managed Agents sessions.

*Then where can I read the agent's reasoning?*
The event stream includes `agent.thinking` events, but they only signal that thinking is progressing. They carry no thinking content. They suit a "working on it" indicator in a user interface, and a panel meant to display reasoning text would have nothing from them to show.

*Can I see those events without writing a stream consumer first?*
Yes. The `ant` command-line tool streams a session's events live into your terminal. Put the session's ID in the shell variable `SID` and run:

```sh
ant beta:sessions:events stream --session-id "$SID" --format yaml
```

The command group is `beta:sessions:events`, which differs from the `beta:sessions` group used for the session resource itself. Leaving this command running in a second terminal lets you follow a long conversation while it happens.